**Q: What is Qualified Health, and how is it connected to the University of Texas?**

Qualified Health is a healthcare-native AI platform. It identifies patients who qualify for life-saving treatments and improved evidence-based management but who would otherwise go undetected. The company works with the University of Texas System (UT System), one of the largest public university systems in the United States, whose health institutions serve patients across Texas. Anthropic's customer case study on the two organizations describes how they use Claude to find patients who need life-saving care, including at The University of Texas Medical Branch (UTMB), where cardiologists review patients whom the platform has pre-screened.